**`initial_events` in Create Session**

`initial_events` is a body field of the beta Claude Managed Agents Create Session endpoint (POST `/v1/sessions`) that lets a first user message be sent in the same request that creates the session. It is an array of events. In the example, the event has the type `user.message` and a `content` array holding one `text` block.

```json
"initial_events": [
  {
    "type": "user.message",
    "content": [{"type": "text", "text": "Where is my order #1234?"}]
  }
]
```